Looking up the block on a single directory connector, instead of listing all of an organization's blocks, takes a GET request with that connector's ID in the path:

```
GET /v1/organizations/connector_request_blocks/{directory_connector_id}
```

This call, part of Anthropic's beta organization API, retrieves the organization's Connector Request Block (the record blocking one directory connector) for the given `directory_connector_id`. It is called Get Connector Request Block.